An engineer at a database-migration startup has a working "Schema lead" agent that hands jobs to an index checker and a query rewriter. The next idea is to plug it, unchanged, under a new "Migration director" agent.

Claude Managed Agents multiagent sessions (beta) do not allow that arrangement. Delegation goes one level deep: an agent that has its own top-level `multiagent` field cannot be on another coordinator's roster, the list of agents it may spawn. The fix is a flat team. The engineer creates a schema agent with no `multiagent` field and lists it beside the two helpers. In the Python SDK, with those three agents already created:

```python
director = client.beta.agents.create(
    name="Migration director",
    model="claude-opus-5-6",
    system="Delegate schema design, index checks and query rewrites. Merge the reports yourself.",
    multiagent={"type": "multiagent_20261001",
                "subagents": {"type": "enabled",
                              "predefined_agents": [schema.id, index_checker.id, rewriter.id],
                              "inline_agents": {"type": "disabled"}}},
)
```

The director now briefs all three directly.